**Can the workshop agent save the postmortem anywhere in its sandbox and still have me download it?**

It can't. The postmortem-report skill in Anthropic's "Ship Your First Managed Agent" workshop states that only files under `/mnt/session/outputs/` reach the user, so a PDF written somewhere else, such as `/workspace/`, would not be delivered. The skill names the exact destination:

```
/mnt/session/outputs/postmortem.pdf
```

This directory is distinct from `/mnt/session/uploads/`, which holds the `app.log` file that the agent reads to compute its chart. File output is Part 4 of the workshop.